**We're an AWS shop, and I always thought "Claude on AWS" simply meant Bedrock. Is that the only route to Claude Haiku 5.5?**

There are three routes on AWS, and one of them isn't Bedrock. Claude Haiku 5.5 is offered through Amazon Bedrock, Amazon Bedrock (bedrock-runtime), and Claude Platform on AWS. Each has its own model ID:

| AWS option | Model ID |
| :--- | :--- |
| Amazon Bedrock | `anthropic.claude-haiku-5-5` |
| Amazon Bedrock (bedrock-runtime) | `global.anthropic.claude-haiku-5-5` |
| Claude Platform on AWS | `claude-haiku-5-5` |

Match the ID to the option you pick. Claude Platform on AWS uses the same string as the Claude API, while the two Bedrock options add a prefix: `anthropic.` for Amazon Bedrock and `global.anthropic.` for bedrock-runtime.